An orchestra's IT contractor added a connector so that librarians could ask Claude which scores are on loan. The tool list is empty, and restarting things at random hasn't helped.

For a Claude Enterprise MCP tunnel, find where the connector's request stops by checking each point on its path, in this order:

1. The tunnel client is connected. **Ready** on the tunnel's page doesn't show this.
2. The connector's organization lists the tunnel under **Tunnels**.
3. The tunnel has a certificate. Claude sends no requests while the page shows **Needs certificate**.
4. The connector URL's subdomain matches a route in each install.
5. The connector URL includes the MCP server's path, such as `/mcp`.

The same sequence applies when adding the connector fails outright. For a research preview tunnel, it holds only on release 3.0.0 or later.